**Migration guide: removing `tiktoken` from a Python project that calls Claude**

Projects that move to Claude from OpenAI models may carry over a helper that measures prompts with `tiktoken`. That helper needs replacing.

**Why it has to go.** `tiktoken` is the tokenizer for OpenAI, a tokenizer being the component that splits text into the tokens a model reads. Applied to Claude prompts, it undercounts by roughly 15-20% when the text is typical. The gap is much wider for source code and for languages other than English, so one correction factor would not fit every input. `gpt-tokenizer` and similar libraries are no substitute, because their estimates are wrong for Claude as well. The Claude API's `count_tokens` endpoint supplies the accurate figure.

**Replace string counts.** In the Anthropic Python SDK, create an `Anthropic()` client and call `client.messages.count_tokens`, giving it the model ID you use for inference:

```python
from anthropic import Anthropic

client = Anthropic()
text = "Summarize this week's release plan."
resp = client.messages.count_tokens(
    model="claude-opus-5-6",
    messages=[{"role": "user", "content": text}],
)
print(resp.input_tokens)
```

The call returns a response object, and the count is its `input_tokens` attribute.

**Replace file counts.** Where the old code tokenized a file, read the file and place its contents in the user message:

```python
resp = client.messages.count_tokens(
    model="claude-opus-5-6",
    messages=[{"role": "user", "content": open("CLAUDE.md").read()}],
)
print(resp.input_tokens)
```

**Finish the sweep.** Search the repository for `tiktoken` and any similar tokenizer, and route each Claude-related use through the endpoint.